**I've reviewed professional development for years, and "partnership" often means a logo on the title slide. Did Teach For America really contribute anything to AI Fluency for K-12 Educators on Claude Academy?**

Yes. Teach For America played a central role in shaping AI Fluency for K-12 Educators, the Claude Academy course it developed in partnership with Anthropic. Two of its contributions went into the content itself. First, it provided real classroom examples. Second, it applied pedagogical expertise, meaning knowledge of teaching and learning, so that the material reflects how educators actually teach and learn. A third contribution concerned testing: Teach For America piloted the exercises directly with teachers and gathered concrete feedback from them.